**Finding the repeated text in a session**

Reading the request logs of a museum guide app, a freelance developer notices that consecutive calls to Claude through Amazon Bedrock look nearly identical. He wants to identify which parts are being processed again and again.

Three kinds of content commonly repeat across requests in a session, and all three benefit from prompt caching, the feature that reuses Claude's computational work from previous requests:

- **System prompts**, the standing instructions, such as the guide's tone and role.
- **Conversation history**, the visitor's earlier messages and Claude's replies.
- **Large documents being analyzed**, such as the exhibition catalogue.

His app sends all three. The initial request writes Claude's work on this content to the cache, and follow-ups with the same content can read it, which makes them cheaper and faster. The cache lives for 5 minutes.